A retired teacher who manages her own savings wants to research a stock with Claude, but she dislikes answers whose numbers she cannot check. She is looking for a source of market information that shows where each statement came from.

Bigdata.com, a listing in the Claude marketplace at claude.com/marketplace/plugins/bigdata, is aimed at that concern. It provides financial news, SEC filings, earnings call transcripts, fundamentals, sentiment, market data and stock research for AI. Its listing says that every answer is cited and that "Every claim traces back to a real source." A citation is what would let her compare a figure with the original document. To get started, she opens the Bigdata.com page and uses its "Add to Claude" link.